**Self-hosted workers and the CLI on Anthropic-managed Google Cloud**

Developers who run Managed Agents with self-hosted workers on Claude Models on Google Cloud (Anthropic managed) write those workers themselves, since the steps for pre-built workers don't apply there. The `ant` CLI can be pointed at this platform with a Google sign-in, a project and a workspace ID, yet one of its commands remains unsupported on it: `ant beta:worker`.